When risk detection in self-hosted Claude Managed Agents suggests changing a tool's permission, turning off tools an agent doesn't need, or moving or replacing a secret with a vault, you can get help with the fix. A prompt can go to Claude Code in the terminal or to Claude Desktop, asking Claude Code to confirm the finding (one risky act in a session), propose the smallest change, and await your approval. Choose **Open in** under **Fix with Claude Code** to send it. No prompt exists for pausing an agent or for memory store fixes that edit or remove a memory.